A founder preparing to pitch an Australian investor hears that the fund uses AI in its research. She is curious whether a person checks that output before anyone acts on it.

At Airtree, a venture capital firm backing founders in Australia and New Zealand, the rule is explicit. Partner Jackie Vullinghs told Anthropic that all content generated by Claude Cowork must be verified and reviewed by a human before it is used for decision-making or published. Cowork is the tool that lets Claude complete tasks autonomously with access to local files. This is Airtree's own internal policy. Vullinghs said the firm needs to be deliberate and transparent about how AI is used in its workflows, especially when handling sensitive information. Key to that, she said, is ensuring the people whose information it holds know "there's always a human in the loop when it counts."